**Where to host a Zoom Team Chat bot**

A developer who has tested a Zoom Team Chat bot locally through ngrok and wants a cloud host for it has five named choices. Vercel is one, used with serverless functions, and the others are Google Cloud Run, AWS Lambda, Heroku and Digital Ocean App Platform. This list appears under "Deploy to Cloud" in the chatbot setup example of the Zoom plugin, a partner-built plugin in Anthropic's knowledge-work-plugins repository.